Starting every feature in a failing state is a simple way to set up a results file for a long-running Claude Code agent:

```json
{ "feature-1": { "passes": false }, "feature-2": { "passes": false } }
```

Both feature names are stand-ins to be replaced with a project's own. This JSON is the minimal example given in the config README of Anthropic's repository anthropics/cwc-long-running-agents, for the file guarded by the `verify-gate.sh` hook (by default `test-results.json`).